Kwame administers developer tools for a company of several hundred engineers. He has been posting reminders that ask everyone to edit their own config so Claude begins each terminal session by asking before it acts, and many people never do.

Claude Code's managed settings let him set this once. `permissions.defaultMode` in managed settings sets the starting permission mode for every terminal session in the organization. For Manual mode, the value is `default`:

```json
{
  "permissions": {
    "defaultMode": "default"
  }
}
```

For terminal sessions, a project or managed default takes precedence over the one in a developer's `~/.claude/settings.json`. Kwame should expect two gaps. A session may start in another permission mode until a server-managed value is cached. Developers can also still switch terminal sessions to auto mode unless he sets `permissions.disableAutoMode` to `"disable"` in managed settings.